**What goes into the dollar figure for a Claude Managed Agents run? And does it matter which cache duration I pick?**

As Anthropic priced it in the defect-search benchmark, the list cost of Claude Managed Agents sessions has two parts: tokens, priced with prompt caching, and session runtime. Cache duration does matter, because cache writes with the 1-hour duration cost more than 5-minute cache writes. That difference affected the benchmark's own accounting. Five Claude Opus 5.5 runs at `high` effort ran partly with the 1-hour duration, so they were priced only from their token counts at 5-minute cache prices. Runtime was a small share in Claude Fable 5.2's solo runs, under 0.2% of a run's cost, and was left out there.